`$message->stopDetails` in the Anthropic PHP SDK carries the category and explanation of a Claude API refusal. The pattern for reading it has two guards: the stop reason must be `'refusal'`, and the details object must not be null. Only when both hold does the code touch the properties.

```php
if ($message->stopReason === 'refusal' && $message->stopDetails !== null) {
    echo $message->stopDetails->category;
    echo $message->stopDetails->explanation;
}
```